How many user profiles does a platform need if it answered No when asked about its end users and holds its own key and bucket? Under Enterprise Frontier Safeguards (EFS) on Claude Platform, the answer is one. That single profile covers everything the application sends, and it is the whole-application user profile. It comes with a restriction: it is for use only with the key and bucket that the platform holds, so it must not be used with a different key or bucket.